All that a school's trivia kiosk needs from Claude is a string to put on the screen. The developer's first attempt grabs whatever sits at the front of the response's content and assumes that it is the hint.

A Claude response's `content` is a list of blocks, each with a `type`, and text is only one kind; a `thinking` block is another. In the Anthropic Python SDK, select by type:

```python
import anthropic

client = anthropic.Anthropic()
response = client.messages.create(
    model="claude-opus-5-6",
    max_tokens=16000,
    messages=[{"role": "user", "content": "Give a hint for: largest planet."}],
)
hint = next((b.text for b in response.content if b.type == "text"), "")
```

The generator skips blocks that are not text, and `next` stops at the first match. The second argument, `""`, is the fallback, so a response with no text block gives the kiosk an empty string.